Priya runs developer tooling at a logistics company and plans to have engineers sign in to the company's cloud provider from inside Claude Code. She wants to know when people will notice, so that her announcement goes out first.

The feature is in-app sign-in (Google, Workforce Identity or Entra ID), which an admin configures in the Enterprise Admin Console. A developer who is signed in to the organization gets its changes with the first Claude Code version that has that in-app sign-in. The `broker` sign-in flow is the exception, because Claude Code in the terminal can't use the OS identity broker. With `broker`, the changes arrive once Priya allows browser sign-in in place of the broker and the developer has Claude Code 2.1.345 or later. Priya should tell developers before either change.